# Troubleshooting: No Visible Reasoning from Claude Sonnet 5.5

**Situation.** A Messages API request to `claude-sonnet-5-5` enables adaptive thinking and includes tools, yet no reasoning shows up in the output.

**First, inspect the blocks.** With the Anthropic Python SDK, walk through `response.content` and check each block's type, because the block kinds keep their contents in different attributes:

```python
for block in response.content:
    if block.type == "thinking":
        print("thinking:", block.thinking, block.signature)
    elif block.type == "redacted_thinking":
        print("redacted:", len(block.data))
    elif block.type == "text":
        print("text:", block.text)
```

**Symptom A: thinking blocks exist, but their text is empty.** The cause is the `display` field of the `thinking` parameter. Claude Sonnet 5.5 defaults it to `"omitted"`, which yields thinking blocks without text. Send `thinking={"type": "adaptive", "display": "summarized"}` and the blocks will hold a summary of the reasoning.

**Symptom B: there are no thinking blocks at all.** Two things can lead to this.

- *Effort is low and the request is easy.* Adaptive thinking on Claude Sonnet 5.5 may skip thinking altogether in that combination. Effort, the setting for how hard the model thinks, is raised through `output_config`. In the Claude Cookbook notebook on extended thinking with tool use, `output_config={"effort": "xhigh"}` makes the small examples reliably produce thinking blocks.
- *The prompt contains nothing to decide.* Asked only "what's the weather in Paris?", Claude Sonnet 5.5 usually calls the weather tool at once, with no thinking. A prompt that hangs a small decision on the tool result makes it reason first. One example is asking whether an outdoor dinner in Paris this evening should move indoors.

**Symptom C: a block has no `thinking` attribute to print.** Check its type. A `redacted_thinking` block exposes `block.data`, and a `text` block exposes `block.text`.